An interior-design studio wants to show clients what each room cost to plan. Its agent handles rooms in separate threads, so the developer sums the thread figures and writes a test asserting that they equal the project total. The test fails.

On Claude Managed Agents (beta), those numbers are not meant to match exactly. A thread retrieval response carries `usage.list_cost`, the cost at public list rates, priced for that thread alone. Each thread's figure is rounded independently, and it leaves out the session's running-time cost. The sum of the threads therefore does not reproduce the session's `list_cost`. The studio can keep the thread figures as an approximate breakdown by room, but the equality test should go. For the total, and for judging how close the project is to its cap, the session's own `usage.list_cost` is the one to read, because the session budget is enforced against the session figure.